**Caching the stable part and leaving the rest fresh**

Suppose a request to Claude on Amazon Bedrock opens with "Summarize this long text" plus the text itself, and closes with a "Focus on" instruction that varies. The developer wants the work on the opening saved and the closing instruction handled anew each time. Prompt caching draws that line at the cache point, the `cachePoint` part placed between the two. Claude stores its work on what precedes the marker, never stores what follows, and processes that trailing content on every request.